Claude Haiku 5.5 (default effort `medium`) cost 12% more per GPQA Diamond question, and Claude Sonnet 5.5 (default effort `high`) cost 25% more, once Anthropic made a Claude Opus 5.5 advisor available to them. Neither model consulted it on any question. A request carries extra input even without a consultation: roughly 1,000 prompt tokens that define the advisor tool, the beta feature that lets a working model escalate to a stronger one.